Product signals (1st-party), community signals (2nd-party), intent signals (3rd-party) and research from RoomieAI and Spark make up the Common Room signal data that Claude can draw on for sales rep work. Claude reaches this data through Common Room's MCP (Model Context Protocol) server. The connection, along with ten skills for common rep workflows, comes from the Common Room plugin, whose README says that all of its outputs rest on these signals.